**Full list of model IDs for Claude compaction that keeps recent turns? Building a config allowlist.**

Keep-tail compaction, which summarizes older turns and resends recent ones word for word, is a beta feature (header `compact-2026-09-04`). On the Claude API it supports 18 models:

- **Fable:** `claude-fable-5-2`, `claude-fable-5-1`, `claude-fable-5`
- **Mythos:** `claude-mythos-5-2`, `claude-mythos-5-1`, `claude-mythos-5`, `claude-mythos-preview`
- **Opus:** `claude-opus-5-6`, `claude-opus-5-5`, `claude-opus-5`, `claude-opus-4-8`, `claude-opus-4-7`, `claude-opus-4-6`
- **Sonnet:** `claude-sonnet-5-6`, `claude-sonnet-5-5`, `claude-sonnet-5`, `claude-sonnet-4-6`
- **Haiku:** `claude-haiku-5-5`

Coverage can be narrower on a cloud platform. For example, the Messages API on Amazon Bedrock offers this beta for Claude Opus 5.5 but does not list Claude Opus 5.6, while Amazon Bedrock (bedrock-runtime) lists both. An allowlist that spans providers should be kept per platform.